Claude in Excel asks for confirmation before fixing a problem it has found in a workbook. It shows what is wrong and the math behind it, explains the recommended fix and what will change, and then waits. Nothing is modified until the user gives a go-ahead such as "Yes, go ahead," which leaves room to verify the logic.